**Outtake's Cyber Agents and the Recon Agent**

Outtake built a fleet of cyber agents as a response to a shift in online abuse: AI is making it cheaper and faster for bad actors to operate on the internet. The job of the fleet is to identify threat networks and then dismantle them. Those networks show up in three forms that Outtake's agents target: fake executive profiles, cloned websites and fraudulent apps.

The Recon Agent is Outtake's cyber investigator, and it is built on Claude. Its starting point is a single threat indicator, and its output is the full adversarial network standing behind that indicator. The claim that this tracing takes minutes comes from the webinar description published on claude.com.

That webinar is titled "Long Running Agents: How Outtake built a cyber investigator on Claude". It is available on demand and brings together speakers from both companies. Outtake is represented by Alex Dhillon, its CEO and Founder, and by Jack Hayford, an Experimental Engineer. Anthropic is represented by Jacob Richards of the GTM Team and Justin Young of Applied AI.

The session includes a live demo of the Recon Agent. Its practical takeaways are aimed at two audiences: builders who are creating long-running agents, and defenders who are reimagining security workflows.